A team that hosts Claude Managed Agents on its own server may want to know which of its agents show risky activity in recent sessions. Self-hosted Claude Managed Agents can review a chosen set of agents and list findings with one row for each risk and agent. This review has a cost, because session content goes to the team's inference provider in calls that the team pays for. The feature is named risk detection, and its setup takes place in the server's console.